**I interrupted my nightly agent, but won't it just start again on schedule?**

**Answer:** It can, since the interrupt affects only the session. For a scheduled agent on Claude Managed Agents (beta), pair `user.interrupt` with pausing the deployment, so that no new scheduled run starts.

Pausing and archiving a deployment differ:

| Action | Effect |
| --- | --- |
| Pause | Stops new scheduled runs. Manual runs are still allowed. |
| Archive | Ends the schedule permanently. |

Pause when you intend to keep the schedule, and remember that someone can still trigger a manual run. Archive when the schedule should end for good. Neither action stops a session that is already running, so the interrupt is needed in both cases.